**Q: The triage memo from the ip-legal plugin cites cases and statutes, so I figure I can drop those straight into a letter without rechecking them?**

You should not. The memo template in the infringement-triage skill of Anthropic's claude-for-legal repository ends with a Citation verification section, which says that every case, statute, registration number, claim quote and exhibit cited in the memo must be verified against the authoritative source before anyone relies on it. It adds that jurisdictional tests vary by circuit and change over time, so the current controlling authority has to be confirmed. A trademark confusion test cited in a memo, for example, needs checking against the law of the circuit involved before it is used.